`sk-ant-api01-...` is the format of a Compliance Access Key, which is created in claude.ai and is the only key type that can carry the `read:compliance_user_data` and `delete:compliance_user_data` scopes. Those scopes unlock the Compliance API endpoints for a Claude Enterprise organization's chats, files, projects and project attachments. An Admin API key, formatted `sk-ant-admin01-...`, is a different credential and has no access to these endpoints. Any chat, file, project or attachment call authenticated with an Admin API key returns 403 Forbidden.